When big stories break, a newsroom's translation service on the Claude API gets throttled for sending too much input. Most of each request is the same long glossary and house style guide, and quiet spells between bursts let the stored copy lapse.

Prompt caching helps with throughput here as well as cost. On the Claude API, cache reads (tokens served from a stored prompt prefix) do not count toward input-token rate limits on most models. Haiku 3.5 is the documented exception. If the glossary's entry survives the quiet spell, the next burst reads it without spending rate limit on those tokens.

For bursts that start 5-60 minutes apart, mark the glossary with the 1-hour lifetime:

```json
"cache_control": {"type": "ephemeral", "ttl": "1h"}
```

On Claude Fable 5.2, Claude Fable 5.1 and their Mythos counterparts, re-sending the previous request with `max_tokens: 0` on the 5-minute default is usually the cheaper way to keep the entry alive.